Some platforms hand a workload its identity provider JWT directly in the environment instead of writing a file. For Workload Identity Federation on Claude Platform, that literal string belongs in `ANTHROPIC_IDENTITY_TOKEN`:

```bash
export ANTHROPIC_IDENTITY_TOKEN="eyJhbGciOiJSUzI1NiIs..."
```

Other platforms project the JWT onto disk and rotate it there. In that case the Anthropic SDK needs a filesystem path, and it opens the file again for each exchange so that it picks up the newest token. The variable for that path is `ANTHROPIC_IDENTITY_TOKEN_FILE`.